A Go team building a deployment agent is about to hand-translate a Python sample so that Claude can keep working during slow rollouts. The feature is async tools on the Messages API: answer a slow call with a `"running"` result, then send the outcome later.

They can start from an existing program instead. The docs tutorial "Build an async tool loop" covers Python, TypeScript, C#, Go, Java, PHP, Ruby and Rust. Adding `?sdk_languages=go` to the tutorial's URL selects Go. Each program comes in five parts, which go into one file in order.

These programs have the same omissions as the reference Python loop: progress updates, further user messages, failed requests beyond the SDK's retries, the cases for server tools, the MCP connector and programmatic tool calling, and settings such as `thinking` and `fallbacks`.